**Two questions to ask before following the standard onboarding steps**

Does this end customer serve Claude onward to their own customers? Are the people using the platform's product unable to prompt the model? A yes to either changes onboarding. The first yes means the customer eligibility rules are the ones to follow, and the second means the rules written for such products apply. Both come up when a platform, a company serving Claude from its Google Cloud project, onboards customers to Enterprise Frontier Safeguards (EFS, beta) on Claude Models on Google Cloud (Google managed).